**Getting a TypeScript MCP server onto npm before registering it**

Because the MCP Registry, which is in preview, stores metadata and no artifacts, the package of a TypeScript Model Context Protocol (MCP) server has to reach npm first. With the `mcpName` property, which the Registry uses for verification, already in `package.json`, install dependencies and build the distribution files:

```bash
npm install
npm run build
```

Run `npm adduser` only when authentication to npm is still needed. The command that then releases the package is:

```bash
npm publish --access public
```